**Can teams on different clouds all use the Safety Cases API?**

*One team calls the Claude API directly, another goes through AWS, a third through Google Cloud. Did this go GA anywhere?*

All three can use it, and it's in beta everywhere. The Safety Cases API, the part of the Compliance API for listing, reading and responding to Safety Cases, is available on the Claude API, Claude Platform on AWS, and Claude Models on Google Cloud (Anthropic managed). On each one, support covers the Messages API on all models, with beta status.

Behavior isn't identical across them. On AWS and Google Cloud, for example, an organization can send 40 message reads per minute and can't read messages that were sent with a user profile.